**I heard that only about half of Spotify's engineers had picked up AI for coding. Is that right?**

No, the reported share is much higher. According to the description of Spotify's Code with Claude session, given by Chief Architect & VP of Engineering Niklas Gustavsson, 96% of Spotify engineers coded with AI at the time of the session. The same description put pull request (PR) frequency up 60%. It drew a conclusion from those two numbers: the constraint at Spotify had moved from writing code to orchestrating it. That shift is reflected in the session's title, which begins "Coding is no longer the constraint."